**Q: I'm new to tracing Claude. If my app counts tokens before sending a prompt, what will I see in the trace?**

A token counting request, `POST /v1/messages/count_tokens`, produces OpenTelemetry spans named `anthropic.messages.count_tokens`. Both the Anthropic SDK and the Claude API emit one, so with tracing set up for both you see two spans with that name. The SDK span, of kind `CLIENT`, has a single child: the API span for that request, of kind `SERVER`. The tree stops there, because the API span has no children. The span kind and the parent follow the same rules as for `anthropic.messages.create`, the span for Messages API requests.